**A short glossary for reading Claude Managed Agents charges**

Claude Managed Agents bills on two dimensions, tokens and session runtime. The terms below use Anthropic's rates in USD.

**Token.** A piece of text that a Claude model processes. One passage has no fixed token count, because the number depends on the model's tokenizer, the language, and the type of content. Token counting, given a request and a model ID, returns the count for that specific model.

**Token rate.** The price per million tokens (MTok). Managed Agents has no price list of its own for tokens, so a session pays the regular rates of the model that its agent uses.

**Cache read.** Input served through prompt caching. The caching multipliers work in sessions exactly as they do elsewhere on the Claude API, and the price varies by model: $0.10 / MTok on Claude Sonnet 5.6, $0.20 / MTok on Claude Opus 5.6, and $0.50 / MTok on Claude Opus 5.

**Web search charge.** $10 per 1,000 searches, which is the standard rate and also applies to searches triggered inside a session.

**Session-hour.** The unit of the session runtime SKU, priced at $0.08 and measured to the millisecond. It replaces the container-hour billing of code execution, so no container charge appears beside it.

**`running`.** The only session status that accrues runtime.

**`idle`.** The status of a session that is waiting for your next message or for a tool confirmation. It accrues no runtime, and neither do `rescheduling` and `terminated`.

**Async tool wait.** A case that resembles idling but is billed. When a session has async tools and other work continues, it stays `running` even though one tool call is waiting for your answer.